Metrics and monitoring tools named for the claude-tag-oncall plugin, an oncall plugin for @Claude in Slack, are Datadog, Grafana, CloudWatch and New Relic. Connecting one unlocks live monitor state and thresholds in place of stale alert text. It also lets Claude split a signal by service, region or version, gives it the series behind every chart, and provides deploy and event overlays.